`voiceEnabled` is the older, single-Boolean way to turn on voice dictation in Claude Code. It has been deprecated since v2.1.92, when the `voice` object replaced it. Claude Code keeps reading it so that older settings files still work, but new configurations should set `voice.enabled`, which applies when both are present. A value of `true` enables dictation only when you're logged in with a claude.ai account and your organization's policy allows voice.

```json
{
  "voiceEnabled": true
}
```